# Briefing: Per-Queue Settings in the Zoom Contact Center API

Four groups of Zoom Contact Center endpoints cover a queue's hours, interrupts, dispositions and callbacks. All are nested under `/contact_center/queues/{queueId}/` and appear in the endpoint inventory of the partner-built Zoom plugin (anthropics/knowledge-work-plugins). Names in backticks after a method are operation IDs.

**Operating hours.** The segment `operating_hours` supports two calls. GET (`getAQueueOperatingHours`) reads a queue's hours, and PATCH (`QueueOperatingHoursUpdate`) updates them.

**Interrupts.** Two segments are involved. A PATCH to `interrupt` (`updateQueueInterrupts`) updates the interrupt settings. The segment `interrupt_menu` handles the menu-based interrupt, which POST assigns (`assignQueueMenuBasedInterrupt`) and whose configuration DELETE removes (`deleteQueueInterruptMenu`).

**Dispositions.** A queue can be assigned individual dispositions and disposition sets. GET on `dispositions` lists the queue's dispositions and POST assigns them. The segment `dispositions/sets` does the same for sets. Unassigning takes a DELETE on `dispositions/{dispositionId}` or on `dispositions/sets/{dispositionSetId}`.

**Scheduled callbacks.** Three operations live under `scheduled_callbacks/`, each with its own final segment:

```
GET    /contact_center/queues/{queueId}/scheduled_callbacks/supportive_slots
POST   /contact_center/queues/{queueId}/scheduled_callbacks/events
DELETE /contact_center/queues/{queueId}/scheduled_callbacks/attendees/{attendeeId}
```

The GET call lists the queue's scheduled-callback availability. The POST call schedules a callback on the queue. The DELETE call removes an attendee from a scheduled callback event and identifies that attendee by `{attendeeId}`.